Cleaning up a crowded Google Cloud project, Arjun finds several Cloud Storage buckets and wants to know whether any is set up for the team's use of Claude on Google Cloud's Agent Platform, and which requests it covers.

The `storage` field of the Claude API's beta Google-managed project data controls answers both questions. It is the customer-owned storage control: your Cloud Storage bucket that is set for each region. Its type is `disabled` when the control is off and has no buckets, and `enabled` when at least one region has a bucket. The control covers the project's requests that name no user profile, and those that name a user profile with no bucket of its own for the project.

```http
GET /v1/organizations/providers/google/projects/123456789012/data_controls
anthropic-beta: google-managed-data-controls-2026-09-01
```

His organization must have proved that it owns the project.